After a hardness problem, a production supervisor proposes three fixes: quarantine the lot, re-inspect the stock, and check hardness on incoming material. She wants to know which ones count as correcting the cause.

In the 8D corrective action report drafted by the root-cause-capa skill in Anthropic's Claude for Manufacturing plugin, D4 holds the ranked causal chains and D5 holds corrective actions. Every D5 action names, on its own line, the D4 link it breaks. The skill's example reads: "breaks link 2, hardness above nominal, by adding incoming hardness verification".

Her incoming check fits that form. A quarantine or a re-inspection breaks no link, so it is not a corrective action. Such an action moves to D3 if it is containment. Otherwise it is labelled "improvement, not corrective action" and left outside D5.